**The three groups of tools in the SNOMED CT Terminology connector**

The SNOMED CT Terminology connector for Claude has 15 tools for working with the SNOMED CT clinical terminology. Sorted by name, they fall into three groups: seven begin with `snomed_`, four begin with `snowstorm_`, and four have neither prefix.

| Group | Count | Tools |
|---|---|---|
| `snomed_` prefix | 7 | `snomed_expand`, `snomed_get_ancestors`, `snomed_get_children`, `snomed_get_descendants`, `snomed_lookup`, `snomed_subsumes`, `snomed_validate_code` |
| `snowstorm_` prefix | 4 | `snowstorm_get_concept_native`, `snowstorm_list_codesystems`, `snowstorm_list_versions`, `snowstorm_search_concepts` |
| Neither prefix | 4 | `fhir_metadata`, `list_terminologies`, `server_capabilities`, `server_health` |

The `snomed_` group is the largest. Three of its seven names start with `snomed_get_` and end in ancestors, children or descendants, the three directions of hierarchy navigation. The other four end in expand, lookup, subsumes and validate_code.

The `snowstorm_` group shares its name with Snowstorm, since the connector acts as a proxy to a configured Snowstorm instance. Two of these tools have "list" in their names (`snowstorm_list_codesystems` and `snowstorm_list_versions`), and two refer to concepts (`snowstorm_get_concept_native` and `snowstorm_search_concepts`).

Of the remaining four, two begin with `server_`, namely `server_capabilities` and `server_health`. The last two, `fhir_metadata` and `list_terminologies`, share a prefix with no other tool. Adding the groups gives 7 + 4 + 4 = 15.